# Worked Example: One Projection Column, from Revenue to Unlevered FCF

The dcf-model skill in Anthropic's financial-services repository supplies Claude with formula templates for a discounted cash flow (DCF) model. This example traces column E, with revenue in row 29 and gross profit in row 33.

Operating expenses are sales and marketing (S&M), research and development (R&D), and general and administrative (G&A), each projected as a share of revenue. EBIT (earnings before interest and taxes) is gross profit minus total OpEx, taxes are EBIT times the tax rate, and NOPAT (net operating profit after tax) is EBIT minus taxes.

```
S&M          =E29*0.15
R&D          =E29*0.12
G&A          =E29*0.08
Total OpEx   =E36+E37+E38
EBIT         =E33-E39
Taxes        =E41*$E$24
NOPAT        =E41-E43
```

The cash flow build starts from NOPAT in row 45. Depreciation and amortization (D&A) and capital expenditure (CapEx) scale with revenue, whereas the change in net working capital (NWC) scales with the change in revenue.

```
NOPAT          =E45
(+) D&A        =E29*$E$21
(-) CapEx      =E29*$E$22
(-) Δ NWC      =(E29-D29)*$E$23
Unlevered FCF  =E57+E58-E60-E62
```

The last line is NOPAT plus D&A, less CapEx, less the NWC change. Cells `$E$21`, `$E$22` and `$E$23` belong to the consolidation column (e.g., "Selected Case"), which pulls from the Bear, Base and Bull blocks. Revenue growth uses the same approach with `=E29*(1+$E$10)` in place of nested IF formulas, a design the skill calls cleaner, easier to audit and a way to prevent formula errors.

These row numbers are examples based on layout planning. Before writing formulas, Claude is told to confirm that they match the actual layout and point to the correct assumption rows. Formulas are tested immediately after creation, and one column is tested before being copied across.